When pull request reviews keep citing a policy that Claude was supposed to apply during coding, Anthropic's AI-native SDLC playbook offers two explanations: the instructions are failing to trigger, or their wording no longer matches the official policy. Those findings are expected to drop towards zero, and the playbook tracks them as a lagging indicator. Its leading indicator is speed of update, measured from the policy owner's approval of a change to the merge of the revised instructions. Both measures assess a skill, the version-controlled folder that holds such instructions.